**Q: I moved to a new apartment after buying annual Claude Pro. Can I upgrade to Ultra today and enter my new billing address?**

A changed billing address requires a different route. If you're moving from an annual Claude Pro plan to the Ultra plan and your billing address has changed, you need to cancel your Pro subscription first. Then wait for that subscription's end date, and only after it passes sign up for a new Ultra subscription with the new billing address. The account credit for a remaining annual Pro balance, given when that balance is greater than the Ultra price, requires that Ultra be purchased with the same billing address as the previous subscription.